Marcus installed the law-student plugin from Anthropic's claude-for-legal repository an hour ago, skipped setup, and went straight to adjusting his preferences with `/law-student:customize`. He got a redirect instead of a menu.

That is the intended behavior. The skill tells Claude to begin by reading the plugin's config file:

```
~/.claude/plugins/config/claude-for-legal/law-student/CLAUDE.md
```

If the file does not exist, or still contains `[PLACEHOLDER]` values, there is no finished profile to adjust. Claude is then told to say:

> You haven't run setup yet. Run `/law-student:cold-start-interview` first — customize is for adjusting a profile you already have.

Marcus needs to run `/law-student:cold-start-interview`, the first-run interview about his classes, bar jurisdiction, learning style and materials. Once that profile exists, `/law-student:customize` has something to change.